An integrations engineer named Tomás is scripting the upkeep of his organization's webhooks and wonders whether changing one setting means resending everything else.

It does not. In the Claude beta API, an update to an organization webhook endpoint changes only the fields included in the request. The full set of calls is small. The collection path creates and lists endpoints:

```
POST /v1/organizations/webhooks
GET  /v1/organizations/webhooks
```

The path with an ID acts on one endpoint:

```
GET    /v1/organizations/webhooks/{webhook_endpoint_id}
POST   /v1/organizations/webhooks/{webhook_endpoint_id}
DELETE /v1/organizations/webhooks/{webhook_endpoint_id}
```

There `GET` retrieves the endpoint, `POST` updates it and `DELETE` deletes it. Tomás sends just the field he wants changed in the `POST`, and the others keep their values.